A production planner notices that some rows in his exports carry dates outside the period both files share. Some record things that happened on the floor, while others are commitments still open. He asks whether they all count as the same kind of failure.

They do not, according to the data-consolidate skill in Claude for Manufacturing. To detect a date-window mismatch (Class 7 of its eight mismatch classes), the skill compares each source's coverage window, meaning the range of dates it covers, before joining. Any activity record dated outside the intersection of those windows is Class 7 and no other class.

Open commitments and reference history are not windowed the same way. They are never Class 7 merely for falling outside the intersection. The rules for each kind of record are in the skill's `join-keys.md` file, under *Date windows by entity*.